**Q: I've seen the steps for taking a resource out of beta in the Anthropic Terraform provider. What about a data source? What do I edit there?**

A: A data source takes two edits. First, change its type from the beta type, whose name contains `beta_`, to the type without `beta_`. Second, remove `betas`, the attribute whose values the provider sends in the `anthropic-beta` header. This is shorter than the procedure for a resource, where you also add a `moved` block so that Terraform doesn't try to destroy the resource and create another.